**What are "preserved records," and does our customer-managed key control them?**

Your key doesn't encrypt them. Even with customer-managed encryption keys (CMEK) enabled on Claude Platform, Anthropic can preserve specific records in three narrow cases. Records preserved that way are encrypted with Anthropic's key rather than yours.

They belong to the same group as other data outside your key, such as audit logs, cache, user account data, and anything written before your key took effect. The exception is limited to specific records in those three cases, but it does mean a statement like "no record can exist outside our key" would be inaccurate. List preserved records among the exceptions when you explain CMEK coverage to your team.